An ID prefix, such as `claude_file_` or `claude_gen_file_`, has exactly one job in the Claude Compliance API for Claude Enterprise chat content: it matters when you delete files that Claude gave a user. It plays no part in downloading content or getting metadata. For those two operations, handle every ID as an opaque string, meaning a value you pass along without inspecting, and select the endpoint according to where the ID was obtained.